**Q: I know MCP tool results over about 150,000 characters get special handling. That number applies everywhere, including Claude Code, correct?**

It doesn't. The threshold of approximately 150,000 characters belongs to claude.ai and Claude Desktop only. There, when a result exceeds it and Claude's code execution sandbox is active, the result is written to the sandbox filesystem rather than passed inline, which keeps an MCP App from hydrating.

Claude Code has its own limit for MCP tool output. The default is 25,000 tokens, and you can configure it through `MAX_MCP_OUTPUT_TOKENS`. Notice that the units differ as well: characters for claude.ai and Claude Desktop, tokens for Claude Code.